UI Theme Designer is a plugin listed in the Claude plugin marketplace, at claude.com/marketplace/plugins/ui-theme-designer. Its listing describes it as a general plugin for coding agents. The agents it serves are those working with two bodies of SAP material: the SAP Help pages for UI theme designer, and the SAP Design System. The second of these includes SAP Fiori design tokens.